**The key policy already names Anthropic's IAM role, so our KMS IP allowlist shouldn't matter for Claude, right?**

It does matter. Granting Anthropic's role access in the key policy and allowing its network traffic are both on the list of requirements for customer-managed encryption keys (CMEK) with AWS KMS. If your AWS environment restricts AWS KMS access by IP address, that restriction has to allow Anthropic's outbound IP addresses.

Take care of it before you set up Claude CMEK, alongside the other AWS prerequisite: the ability to create keys and set their policies through `kms:CreateKey` and `kms:PutKeyPolicy`. An environment with no IP restriction on AWS KMS access has nothing to change here.